**Q: New to this. I figured that with Claude Code's HIPAA example settings, someone has to click approve on every shell command Claude runs. Isn't that so?**

Not by default. In Claude Code, sandboxed Bash commands run without a prompt while `sandbox.autoAllowBashIfSandboxed` is at its default of `true`, apart from the exceptions documented for auto-allow mode. For those commands the control is the sandbox itself, which in the example `settings-hipaa.json` limits commands to the hosts you list, rather than a person's approval. The HIPAA settings example README in the anthropics/claude-code repository says to set `sandbox.autoAllowBashIfSandboxed` to `false` if your policy requires a person to approve each command.